`user.message` events in Claude Managed Agents (beta) benefit from message queuing: the server holds user events and works through them in arrival order. A client may therefore post message two while message one is still unanswered. Queuing is suspended in two states, `stop_reason: requires_action` (a call is waiting on the client) and `budget_reached` (the session is paused at its budget). In both, a `user.message` returns a 400, although with async tools a session that is waiting on the client usually accepts it.